**What ends on February 16, 2027**

At 18:00 UTC on February 16, 2027, which is 10 AM Pacific Time, every organization that uses Auto mode in Claude Desktop on 3P loses a fallback. Until that moment, actions that the model provider leaves unreviewed are reviewed by a check inside Claude Code, the software that runs Claude Desktop's sessions. This fallback is called the built-in safety check.